After you swap one Claude Managed Agents (beta) webhook endpoint for another, the value you used to verify deliveries no longer belongs to the endpoint that receives them. Every endpoint gets a secret of its own at creation: 32 bytes, beginning with `whsec_`, displayed a single time. Save it somewhere secure as soon as it is shown, because it won't be shown again. This value is the endpoint's signing secret, and the variable to change is `ANTHROPIC_WEBHOOK_SIGNING_KEY`.